**We added a tool for messaging the user and we answer `wait` calls with the recommended text. I assume that guarantees we always receive Claude's reports during async calls?**

No, it improves the odds without guaranteeing anything. On the Claude API, a send-to-user tool and the recommended text for answering a wait call both make it more likely that your application gets Claude's reply or report. Claude can still write text and then call `wait`, the tool that holds for running calls. On some models, text before a tool call can come back as a `thinking` block, empty at the default `thinking.display`.

Your model matters too: the recommended wait-answer text helps less on Claude Fable 5 than on the other models. Don't build logic that assumes every report will arrive.